Victor's agency rolls out software updates slowly, and a group of field laptops is held on an older Claude Desktop release. He is tidying up the agency's Claude for Government setup and plans to allow only the newest models while removing the ones people use now.

That plan could leave the field staff without a working model. Newer models can require a newer version of Claude Desktop, and a model removed from a seat tier stops working at once. A seat tier is the assignment whose **Allowed models** decide what each member sees.

While those devices stay on the older version, Victor should keep the models those members currently use in their tier's **Allowed models**.